# Worked example: a parallel worker and traced requests with the Anthropic CLI

Priya uses the Anthropic CLI (`ant`) 2.16.0. Her worker handles several session threads, and their tool calls queue behind one another.

**Running calls in parallel.** One call at a time is the default. Version 2.16.0 (2026-12-03) added `--max-concurrent-calls` to both `ant beta:worker poll` and `ant beta:worker run`, so she adds it to her existing command:

```sh
ant beta:worker poll --max-concurrent-calls 4
```

Because 4 is above 1, tool calls from different session threads now run in parallel. A negative value would remove the limit.

**Passing trace context.** Priya wants her API requests to carry OpenTelemetry baggage, the context that travels with a trace. Version 2.9.0 (2026-11-10) began reading it from the `BAGGAGE` environment variable and sending the value in the `baggage` header, the same way requests continue the trace in `TRACEPARENT`. This happens only while tracing is on. Since 1.41.0 (2026-10-14), tracing is off unless `OTEL_EXPORTER_OTLP_ENDPOINT` or `OTEL_EXPORTER_OTLP_TRACES_ENDPOINT` is set.

```sh
export OTEL_EXPORTER_OTLP_ENDPOINT="<endpoint>"
export BAGGAGE="<baggage>"
```

**Reading a credentials note.** On stderr she sees that `ANTHROPIC_API_KEY` is overriding her profile. The note identifies the variable, the profile and the fix, wording that 1.43.0 (2026-10-19) introduced. It also covers `ANTHROPIC_AUTH_TOKEN`.

**Checking other flags.** Her version has `--color` and `--no-color`, both added in 2.16.0. That release also added the beta analytics list of projects in the new projects experience.